**I plan to rebuild only the sandbox image with Git added and tag it `latest`. Will the `cma-sandboxes` Helm chart pick that up?**

That plan differs from the supported procedure in two places: which images you build and how you tag them. For Claude Managed Agents (beta) on Kubernetes, adding tools such as Git or Python goes like this:

1. Build both images, dispatcher and sandbox, from the repository at the release's tag. The Install section of the install guide in `anthropics/anthropic-cli` has the commands.
2. Push them to your registry under the names `cma-dispatcher` and `cma-sandbox`. Tag each with the chart's version, for example `0.1.2` if you install with `--version 0.1.2`.
3. Point `image.registry` at your registry.

Anyone who pins image digests must switch to the digests of their own images.